Limiting which MCP servers can run in Claude Code calls for a managed allowlist built from `serverUrl` entries for remote servers and `serverCommand` entries for stdio servers. Matching on a label doesn't give that protection. Any server can be called `github` by the person configuring it, and the display name of a claude.ai connector may change later. For those reasons a `serverName` entry, whether it sits in `allowedMcpServers` or `deniedMcpServers`, doesn't count as a security control.